**My understanding is that in Anthropic's Founder's Playbook, Claude Code runs the security scan and then the results go to Claude for planning. Is that correct?**

Yes, that is the division of work the playbook describes for Launch stage startups. Claude Code scans the codebase for vulnerabilities and compliance gaps, and the founder then feeds those findings to Claude. Claude's help covers two jobs. One is prioritizing the remediation work, meaning the fixes that the scan shows are needed. The other is designing the controls, audit logging and access management that, according to the playbook, enterprise buyers will ask for before they sign.